**Question.** I'm new to tool use with Claude. My Ruby code streams a request with tools, and I need the arguments to actually run my function. I was waiting for a complete arguments object to show up while streaming, but I only get scraps of JSON. Where's the usable version?

**Answer.** It's on the accumulated message. During streaming, the Anthropic Ruby SDK delivers tool input only as fragments. Once the stream ends, `stream.accumulated_message` holds that input parsed. Loop over its `content` and read `block.input` from blocks whose type is the symbol `:tool_use`:

```ruby
stream.accumulated_message.content.each do |block|
  puts block.input if block.type == :tool_use
end
```

The stream here comes from `client.messages.stream` with `tools:`. The `accumulated_message` call waits for the end of the stream before it returns.